**`default`, `choices`, and `isSecret` on template variables**

`default`, `choices`, and `isSecret` are additional properties, beyond `description` and `isRequired`, that URL template variables support in a `remotes` entry of `server.json` for the MCP Registry (in preview), which lists Model Context Protocol servers. This entry uses `choices` and `default` for a region placeholder:

```json
{
  "type": "streamable-http",
  "url": "https://api.example.com/{region}/mcp",
  "variables": {
    "region": {
      "description": "Deployment region",
      "isRequired": true,
      "choices": [
        "us-east-1",
        "eu-west-1",
        "ap-southeast-1"
      ],
      "default": "us-east-1"
    }
  }
}
```